An organization with a mix of `claude_proj_` IDs (classic claude.ai projects) and `chan_` IDs (projects in the new projects experience) doesn't need separate tagging code for each. Either ID can be the first argument when setting labels that group usage and cost, as in this Python SDK example:

```python
client = anthropic.Anthropic()

project_tags = client.beta.organization.apps.projects.tags.update(
    "claude_proj_01KGp4eZNug9ri4kE35RSppq",
    tags={"cost_code": "CC-4410", "team": "research"},
)
```

The call belongs to the Admin API's project tag endpoints, which cover both project kinds and are in beta for eligible Claude Enterprise organizations.